**Q: As I understand it, invoice-chase verifies the Airwallex tool names instead of trusting a fixed list. True, and which ones?**

A: True. Airwallex's own guidance is to take tool names from the connected server's tool list rather than assume them, and the invoice-chase skill in Anthropic's small-business plugin follows that advice. On first use, the skill tells Claude to confirm that three tools exist by name:

```
list_billing_invoices
retrieve_billing_customer
create_payment_link
```

If the production Airwallex server names these tools differently, Claude is told to adapt to the names that the server lists. The production server is the one behind the airwallex connector, which the plugin declares.